A reviewer at a news publisher spots what looks like a dangling reference. The team's Helm `values.yaml` for its Claude Enterprise MCP tunnel, which connects Claude to an article archive, still points at a Kubernetes Secret that was deleted last week. She opens a pull request to remove the line, worried that the next upgrade will break.

The line is `certificates.setupTokenSecret`, and it should stay. The Secret held the setup token, a credential whose holder can add or revoke a certificate authority on the tunnel. A running install doesn't need that token, so the team was right to run:

```bash
kubectl -n mcp-tunnel delete secret tunnel-setup
```

Later upgrades and syncs work without the Secret, so the install's `certificates.setupTokenSecret` value is left in place. She can close the pull request and confirm that an Owner revoked the token, since deletion doesn't revoke it.